A reply signed "Sent using Claude" answered a Deepgram customer's report of sustained text-to-speech degradation. The cause turned out to be a low-baseline server-side stream error rather than an outage, and the client-side fix was reconnect-on-1011. Both findings, which overturned an engineer's earlier guess, came from Deepgram's incident-response skill, a Claude Code setup that has Loki and Prometheus access.